A team moves a classifier from Sonnet 4.6 to Haiku 4.5, keeps its 3K-token prompt and `cache_control` marker as they were, and finds that Claude prompt caching has stopped with no error. Opus 4.6 would have skipped that prompt too, while Opus 4.8 and Claude Opus 5 would cache it. Another team upgrades from Opus 4.8 to Claude Opus 5 and sees a 700-token prompt cached for the first time, because the threshold halved from 1024 to 512 (a value to verify in the prompt caching docs). Both outcomes come from the per-model minimum cacheable prefix.